Merging a policy file into a repository will not start Claude Approvals if the feature was already blocked for the whole Claude organization. When the organization allows it, Claude Approvals can run in repositories with a policy file, though a repository or its GitHub organization can still have it switched off. The Claude Compliance API shows which state was set through a required boolean named `enabled`: `false` for blocked, `true` for allowed. That field belongs to the `claude_code_approvals_org_settings_updated` activity, listed by `GET /v1/compliance/activities`.